**Q: Total beginner here. Is there a simple way to picture how MCP and skills relate in Claude?**

Anthropic's "Complete Guide to Building Skills for Claude" uses a kitchen analogy. MCP, which connects Claude to outside services, provides the professional kitchen: access to tools, ingredients and equipment. Skills, which are folders of instructions for Claude, provide the recipes: step-by-step instructions on how to create something valuable. The kitchen is what there is to work with, and the recipe says which steps to follow. Together, the guide says, MCP and skills enable users to accomplish complex tasks without needing to figure out every step themselves.